**Q: My CLAUDE.md has project conventions in it. I assumed every Claude Code subagent starts with it loaded, but Explore acts as if it hasn't seen it. Bug?**

That's intended behavior. Two of Claude Code's built-in subagents, Explore and Plan, start without your CLAUDE.md files. They also start without the git status snapshot. Both are left out to keep research fast and inexpensive.

Explore is the built-in agent for searching and analyzing a codebase, and Plan is the one Claude can use during plan mode to design an implementation. Don't assume that either has your CLAUDE.md instructions or the git status snapshot at startup. They do still inherit the parent conversation's permission rules.